A logistics analyst named Tomás spends mornings in his employer's Claude organization, which runs Claude Desktop through the Enterprise Admin Console, and wants to spend an afternoon in a volunteer group's organization. He expects a quick toggle and asks the help desk what will happen.

In Claude Desktop, every move into or out of an organization that uses the Enterprise Admin Console restarts the app. To leave, Tomás opens the account menu, chooses **Log out** or the other organization, and signs in to Claude again. Leaving also ends his in-app sign-in to his employer's inference provider, the service that handles the organization's model requests, so that sign-in won't survive the afternoon away. Moving back into the employer's organization brings another restart.